**I remember that on macOS a Claude Code deny rule like `Read(//etc/**)` missed `/private/etc/hosts`, so I've been writing both paths. Is that still necessary?**

Not on v2.1.268 or later. Your memory matches the earlier behavior: before Claude Code v2.1.268, a deny or ask rule written through a symlinked directory didn't apply when the path was given by its real location.

Now, on macOS and Linux, such a rule also applies where the directory really lives, provided the pattern uses a `//` (filesystem root), `~/` (home directory), or `/` (settings source) anchor. Since `/etc` resolves to `/private/etc` on macOS, `Read(//etc/**)` blocks `/private/etc/hosts` too.

This extension concerns deny and ask rules. Allow rules still require both the requested path and the resolved file to match.